**Q: Will the agent know why I stopped it? I'm sending `user.interrupt` in Claude Managed Agents (beta) when it starts editing the wrong file, and I'd like it to understand that.**

It won't learn anything from the interrupt itself. The agent does not see `user.interrupt` as a message; it just halts mid-task and the session goes `idle`. Your explanation has to travel in a follow-up `user` event, such as a `user.message` saying "Leave the config file alone and edit the README instead."

That makes a correction two steps: interrupt first, then send the new instructions through `POST /v1/sessions/{id}/events`. A session paused at its budget (`budget_reached`) is a special case, because there the interrupt is accepted and ignored, and a `user.message` returns a 400.